**Q: Our humanitarian organization is new to AI. I gather Prosper Global recommends assessing privacy use case by use case, not once for the whole tool. Have I got that right?**

Yes. Nayid Orozco, who manages Prosper Global's Claude deployment, advises doing a privacy impact assessment for each real use case before scaling it, "because the risk lives in the use case, not in the tool." The advice came in Anthropic's "Claude for Nonprofits" Q&A, in answer to how a humanitarian organization can begin using AI responsibly. Orozco also recommends starting small and bounded, and putting data protection first rather than last.